According to the launch-review skill in the product-legal plugin of Anthropic's claude-for-legal repository, the team's risk calibration table is "the difference between this skill and a generic checklist." The table records what blocks a launch and what is merely FYI at the company, and Claude is told to match the team's actual practice. The skill gives an example: if the table says "new data collection → PIA, ships in 1-2 days," where a PIA is a privacy impact assessment, the review should not say that a full DPIA (data protection impact assessment) and regulatory consultation might be required.